**One `BetaManagedAgentsGitHubRepositoryResourceParams` per repository**

Each `BetaManagedAgentsGitHubRepositoryResourceParams` instance in the Anthropic Java SDK stands for one GitHub repository, with a `url`, a `mountPath` and an `authorizationToken` of its own. A Claude Managed Agents session (beta) can mount several repositories, so a job that covers a frontend and a backend builds two instances.

```java
import java.util.List;

var resources = List.of(
    SessionCreateParams.Resource.ofGitHubRepository(BetaManagedAgentsGitHubRepositoryResourceParams.builder()
        .url("https://github.com/org/frontend")
        .mountPath("/workspace/frontend")
        .authorizationToken("ghp_your_github_token")
        .build()),
    SessionCreateParams.Resource.ofGitHubRepository(BetaManagedAgentsGitHubRepositoryResourceParams.builder()
        .url("https://github.com/org/backend")
        .mountPath("/workspace/backend")
        .authorizationToken("ghp_your_github_token")
        .build()));
```